**Keep the backlog or trim it?**

A construction firm's script works through a list of session IDs from engineers' laptops and has one rule for 404s. The developer cannot decide whether that rule should delete the ID or save it.

No single rule works. The Claude Compliance API has two 404s for local sessions (those on users' machines), both typed `not_found_error`, so the script must read the message text.

| Message | Handling |
| --- | --- |
| `Local session not found.` | Check `GET /v1/compliance/apps/sessions/local`. If the ID is absent, its transcript is not retrievable, so remove it from the queue. |
| `Local sessions are not available.` on every call, including the list | Keep the queued IDs and retry on the next scheduled run. |

Matching on status and `error.type` is the normal practice, because messages might be reworded over time. This pair is an exception in which only the text separates the responses.